**Q: My Claude Code mod listens on `session.append` for the text that `/compact` prints. It matched on door `command` and worked fine, and now it never fires. What broke?**

The door changed. In Claude Code 2.1.333 (November 30, 2026), what `/compact` prints began reaching `session.append` by door `compaction`. The door is the label for the way content arrives at `session.append`, and it is the value your mod matches on.

This was announced as a breaking change: mods that match `/compact`'s output on door `command` stop catching it. Update your mod to match door `compaction` for that output. The change concerned what `/compact` prints, so that is the match you need to edit.